**Before retiring a Claude API key, I want to see all the traffic that went through it. Which filter should I use?**

Use `api_key_ids[]`. In the beta Usage and Cost Analytics API, it matches every request the key authenticated, whoever the request is attributed to:

```text
api_key_ids[]=apikey_01Rj2N8SVvo6BePZj99NhmiT
```

The similar-looking `actor_ids[]=apikey_...` filter answers a narrower question. It matches only requests attributed to the key itself. Requests from a personal key or service account key are attributed to the linked user or service account, so `actor_ids[]` with that key's ID leaves them out. A workspace key (legacy) has no linked identity and is its own actor. The `api_key_id` dimension applies only to Claude Console organizations.